Only authenticated members of an organization can view the pages that its coding sessions publish, and there is no way to make them public. A page starts out private to the person who authored it, who may then share it, directly from the page, with teammates and the wider organization. Anthropic set out these rules on June 18, 2026 for artifacts in Claude Code.